**I went looking for some "budget removed" boolean on Claude Managed Agents events and found none. How is removal represented?**

No such flag exists. Removing a session budget means updating the session with `budget: null`, and the `session.updated` event that follows carries `budget: null` in the same way. That null value is the indication, so match on it in your event handler.

Be deliberate about sending it. Removal is permanent: once a session's budget is gone it can never be re-added, and the session has no spend ceiling from then on. If it was paused at `budget_reached`, its work resumes automatically. To give the session more room while keeping a ceiling, change the cap instead.